**Checking whether a sandboxed Bash command succeeded and produced files**

An application using the Claude API code execution tool often needs to know whether a shell command worked and which files it generated. A `return_code` of 0 signals success, and any non-zero value signals failure, with error messages in `stderr`. Normal output appears in `stdout`. Generated files are found through the `content` list: each file left in the call's output directory, `$OUTPUT_DIR`, gets an entry whose `file_id` the Files API uses to fetch it. These four fields together make up the result type `bash_code_execution_result`.